A 10x gain in productivity is what Anthropic says top technical leaders get from using subagents, hooks and advanced workflows in Claude Code. The claim appears in Anthropic's description of an on-demand webinar that shows all three in live demonstrations. The session that contains those demonstrations is titled "Claude Code Best Practices: Power User Insights from Lightspeed Portfolio Companies."